Task budgets carry beta status everywhere they are offered. The feature, which gives a supported Claude model an advisory token budget for a full agentic loop under the header `task-budgets-2026-03-13`, is supported on the Claude API, Claude Platform on AWS, Microsoft Foundry, and both variants of Claude Models on Google Cloud: Anthropic managed and Google managed. All five list it at the same beta level.